Drivers at a parking garage's help screen ask simple things, such as where to pay or which level has chargers. On Claude Fable 5.1, one system prompt line usually kept replies immediate:

```text
answer directly without deliberating
```

Since the switch to Claude Fable 5.2, replies start more slowly, and the developer has tried repeating the line with more emphasis.

The line is the wrong control for this model. Claude Fable 5.1 usually followed it, but it doesn't stop Claude Fable 5.2 from thinking at `medium` effort and above. The default effort for Claude Fable 5.2 on the Claude API is `high`, which falls in that range.

The developer should remove such lines and lower the effort level, the setting that determines how much the model thinks and how long a turn takes. The new level needs testing against the garage's own evals.